An MCP tunnel stays in the same Workspace for its whole life and is never moved to a different one. Which Workspace that is can be read from the `BetaOrganizationTunnel` object, returned by the Claude Admin API's deprecated beta endpoint `POST /v1/organizations/tunnels/{tunnel_id}/archive`. The value is a Workspace ID string, although a tunnel in the default Workspace may show `null` there. The field to read is `workspace_id`.